**Gateways outside the declared blocks keep their old behavior**

Suppose a machine's managed settings declare one owned public IPv4 block, and the developer signs in to a different self-hosted Claude apps gateway. If that gateway has a private address, Claude Code's `/login` still accepts it. If it has a public address that falls in none of the declared blocks, `/login` still refuses it. The declaration that leaves both cases untouched is `gatewayInternalNetworks`, which Claude Code reads from v2.1.268 onward.